A sailing charter company's chat assistant sounds like itself until it looks up a price. The reply after the lookup drops the assistant's name and tone, because the developer's hand-written second request to Claude left out the system prompt.

Anthropic's example support chatbot, written with the Anthropic Python SDK for `claude-opus-5-6`, routes every Claude API call through one method, `generate_message`. Both the first call and the follow-up after a tool result send `model=MODEL`, `system=IDENTITY` (the system prompt), `tools=TOOLS` (the tool definitions) and the full `session_state.messages` history, with `max_tokens=2048`.

```python
# inside generate_message(self, messages, max_tokens)
response = self.anthropic.messages.create(
    model=MODEL,
    system=IDENTITY,
    max_tokens=max_tokens,
    messages=messages,
    tools=TOOLS,
)

# the follow-up passes the same arguments as the first call
follow_up_response = self.generate_message(
    messages=self.session_state.messages,
    max_tokens=2048,
)
```

Sending the charter bot's second request through the same method restores the missing setting.